Every time Oluwaseun asks Claude for a slide deck, he starts by describing his company's colors, fonts and page layout. He runs marketing for a furniture maker and produces several decks and documents a month, so the repetition adds up.

Anthropic's guide "Skills explained," dated March 5, 2026, uses this very problem as its example of a Skill, meaning a folder of instructions, scripts and resources that Claude loads when it is relevant to a task. The suggestion is to create a brand guidelines Skill that includes the company's color palette, typography rules and layout specifications. Anthropic says that when Claude then creates presentations or documents, it applies these standards automatically, without the user explaining them each time. Oluwaseun would write the three kinds of rules into the Skill once and then simply ask for the deck.